# `resolveSettings()` and `policyOrigin`

`resolveSettings()` is an Agent SDK function that shows which managed settings source is selected on a machine that only runs Claude Desktop. Its `sources` list includes a `managed` entry, and that entry's `policyOrigin` is `plist`, `hklm`, or `file`. The value identifies the selected client-side source, which must carry the Claude apps gateway snippet made of `forceLoginMethod`, `forceLoginGatewayUrl`, and `parentSettingsBehavior: "merge"`.